A junior developer at a small logistics firm has a fresh test file for a sign-in system but no code for it to test. She wonders whether running the tests now makes sense, since nothing can pass.

Anthropic's guide "Scaling agentic coding across your organization" runs them at exactly this point. Its appendix (Chapter 08) contains a test-driven development example, a workflow in which tests are written before the code they check. After Claude Code writes the tests in Step 1, Step 2 runs them:

```
pytest tests/test_auth_system.py -v
```

The expected output is that all tests fail with an ImportError or similar. They fail because the implementation doesn't exist yet: the test file imports from `auth_system`, and that module is generated only in Step 3. The same command is run again in Step 4, where all tests are expected to pass.